**I assumed every Claude model is offered everywhere on Google Cloud's Agent Platform. Can I pick any location for Claude Code?**

That assumption doesn't hold. On Agent Platform, formerly Vertex AI, which Claude models are available varies across specific regions, multi-region locations, and global endpoints. Claude Code supports all three endpoint types, but a given model may not be offered in the location you chose.

If the model and location don't match, you may need to change one of them. Either switch to a supported location by setting the `CLOUD_ML_REGION` environment variable to `global`, a multi-region location such as `eu` or `us`, or a region such as `us-east5`, or stay where you are and specify a model that the location supports.